**`Not logged in` from `claude -p` inside a hook**

A Claude Code hook or Bash command that calls `claude -p` can fail with the error `Not logged in`. The fix is to provide a credential in the hook or command itself, for example `ANTHROPIC_API_KEY`. The subprocess environment scrub (`CLAUDE_CODE_SUBPROCESS_ENV_SCRUB`) need not be on for this to happen: whether or not credentials are being scrubbed, the nested run doesn't receive `CLAUDE_CODE_OAUTH_TOKEN`.